**Troubleshooting: MCP responses that seem incomplete**

These entries apply to the Model Context Protocol (MCP) schema version 2026-07-28. A reply to a request is a `JSONRPCResponse`, which holds either the result or an error and takes one of two shapes:

```ts
interface JSONRPCResultResponse {
  jsonrpc: "2.0";
  id: RequestId;
  result: Result;
}

interface JSONRPCErrorResponse {
  jsonrpc: "2.0";
  id?: RequestId;
  error: Error;
}
```

**Symptom: a validator rejects an error reply that has no `id`.**
The validator is too strict. An error response signals that something went wrong with a request, and only `jsonrpc` and `error` are mandatory in it. Mark `id` as optional for this shape.

**Symptom: a success reply arrives without `id`, or without `result`.**
Here the sender is at fault. A `JSONRPCResultResponse` is the successful, non-error reply, and none of its three fields is optional. Relaxing the `id` rule for errors should not relax it for results.

**Symptom: a reply succeeded but holds no data, and the application treats it as a failure.**
Success without data is a defined case. `EmptyResult` is a `Result` that indicates success and carries no data. Failure is expressed by an error response with an `error` field, so the amount of data in `result` is the wrong thing to test.

**Symptom: handler code reads `result` and finds nothing.**
The message may be the other member of the union, `JSONRPCResultResponse | JSONRPCErrorResponse`. Check for `error` first, and read `result` only when the reply is the successful kind.